More than 100,000 users had joined since an October launch: that is the growth figure Anthropic's customer case study gives for a chronic illness app that turns daily voice and text conversations into symptom patterns and doctor-ready summaries. The app is Juno, an AI health assistant whose agents run on Claude and whose product took shape during Y Combinator's Spring 2026 batch.